The `launch-review` skill in the product-legal plugin of Anthropic's claude-for-legal repository includes a privacy handoff for launches that touch personal data. Claude first runs triage:

```
/privacy-legal:use-case-triage [feature]
```

If triage returns PIA REQUIRED or DPIA MANDATORY (a PIA is a privacy impact assessment, a DPIA a data protection impact assessment), Claude then runs:

```
/privacy-legal:pia-generation [feature]
```

The skill is explicit that Claude should trigger this step: "Don't just note "PIA needed" — trigger it."